**Who can turn off the thumbs buttons for our company's Claude account?**

*Question:* We're on a Claude Team plan. Can any of us decide whether people send those thumbs up / thumbs down ratings to Anthropic, or does it take a particular role?

*Answer:* That control belongs to two roles: Primary Owner and Owner. On Claude Team and Enterprise plans, a person holding either role can manage whether members of the organization are able to submit feedback to Anthropic through thumbs up / thumbs down. If you hold neither role and want the behavior changed, take the request to your organization's Primary Owner or one of its Owners, who can adjust the setting called "Rate chats."